**Q: Who sells the most in my Etsy category? Any way to ask Claude?**

Competitor Shop Tracker for Etsy, a plugin in the Claude marketplace, includes a skill for that named `top-shops-in-category`. A skill is one of the plugin's named tasks, and this one, according to the plugin's listing, shows the leading Etsy shops of a category by sales, reviews or listings. Sales is the measure that answers your question, while reviews and listings are the other two ways to view the leaders. The skill is meant for when a seller asks who sells most in a category, or wants top Etsy shops or best sellers in a niche.